**SKILL.md: frontmatter first, instructions second**

SKILL.md is the required main file of a Claude skill. It begins with YAML frontmatter, the block between `---` lines that holds the skill's name and description. According to Anthropic's "The Complete Guide to Building Skills for Claude", the actual instructions follow that block and are written in Markdown. The opening of the guide's template shows the order:

```markdown
---
name: your-skill
description: [...]
---

# Your Skill Name

## Instructions
```